Bugs that would break production are what Claude looks for by default when it reviews a GitHub pull request through Code Review, a feature of the Team and Enterprise plans. A team that wants to adjust this emphasis on correctness and have different things flagged adds guidance files to its repository. Those files are named `REVIEW.md` and `CLAUDE.md`.